**What fields come back for each role in the Compliance API?**

*I'm setting up table columns for the role list and need to know what each record contains.*

Plan for five columns. Every object in the `data` array returned by the Claude Compliance API's List Compliance Roles endpoint (`GET /v1/compliance/organizations/{org_uuid}/roles`) has `id`, `name`, `description`, `created_at` and `updated_at`. The `name` field is a string holding the role's name, and `description` is a string describing the role. The `id` is the role identifier, and the two timestamp fields record creation and last update; both may be null. One record looks like this:

```json
{
  "id": "rbac_role_01SGBg3kEnZrdsVR2QmyJbvD",
  "created_at": "2025-03-12T18:22:41.123456Z",
  "description": "Full administrative access to organization settings and members",
  "name": "Organization Admin",
  "updated_at": "2025-03-14T09:05:17.456789Z"
}
```